Setting visibility back to **Private** is how a user stops sharing a Claude Code cloud or Remote Control session. This should happen before the user moves on from the session or the organization. The link continues to work after the session is archived, after Remote Control is turned off, and after the terminal is closed. A link shared as **Team** also keeps working after the sharer leaves the organization or is removed from it.